# Questions and Answers on the Zoom Plugin's Form Completion Assistant

**Where does this guide live, and what does it cover?**
It sits under `skills/general/use-cases` in the partner-built Zoom plugin, part of Anthropic's knowledge-work-plugins GitHub repository. Titled Form Completion Assistant with Co-Browsing, it explains how to walk customers through complex forms in real time, using visual assistance and co-browsing with privacy protection through the Zoom Cobrowse SDK.

**Is it meant only for lending?**
No. The sample is a loan application, but the guide lists more targets. Financial services also covers account opening forms, investment questionnaires and insurance claims. For healthcare it names telehealth registration, medical history questionnaires, insurance enrollment and patient intake forms. For e-commerce it names custom product configurators, subscription sign-ups, B2B order forms and complex checkout flows.

**How does the SDK get onto the customer's page?**
A loader snippet creates a global called `ZoomCobrowseSDK` and inserts a non-async script tag. The script address includes the app's SDK key, held in `ZOOM_SDK_KEY`:

```javascript
loadJs(`https://us01-zcb.zoom.us/static/resource/sdk/${ZOOM_SDK_KEY}/js/2.13.2`);
```

Here `loadJs` is a helper inside the loader that builds the script element.

**What starts a co-browsing session?**
The customer clicks the help button. The page then POSTs `role: 1`, the form type, the current step and a user ID to a server endpoint, `/api/form-assistance-token` in the example, and passes the token it receives to `sessionRef.start({ sdkToken: token })`. The variable `sessionRef` holds the stored SDK session.

**Can the customer end the session?**
Yes. The widget that shows the PIN for the agent includes an "End Assistance" button, which ends the session and hides the widget:

```javascript
document.getElementById("end-session").addEventListener("click", () => {
  if (sessionRef) {
    sessionRef.end();
    document.getElementById("help-widget").style.display = "none";
  }
});
```